Spend that a claude.ai project incurred while its `cost_code` was `CC-4410` stays under `CC-4410`, even after someone switches the project to a different code or removes the tag. Likewise, tagging a project today doesn't pull its past usage into the new value. The reason is the attribution rule for reports by project tag in the Usage and Cost Analytics API (beta, Claude Enterprise): usage follows the value that the project had at the time it occurred.